Managing every sandbox and approving any network rule are powers granted by a single credential in the openshell-policy quickstart for Claude Managed Agents. Three services rely on it, namely the dispatcher, the reviewer and the audit collector. When TLS is enabled on the gateway, each sandbox's supervisor container also receives it from the Docker driver, and that container is unreadable from the agent's container. The credential is the client certificate of the NVIDIA OpenShell gateway.